A solo developer publishes a few single-file writing guides for agents from her MCP server. None of them has subfolders, and she would rather not write folder-browsing code that nobody needs. She worries that clients will ask for it anyway.

They will not, under SEP-2640, the MCP Skills Extension proposal created 2026-04-23. Her guides are skills, directories with at least a `SKILL.md`. By declaring the extension she commits to `skills/list` and `skills/get`. The method `resources/directory/read`, which lists the direct children of a directory resource, is optional and has an additional gate: the `directoryRead` capability setting.

A server that does not declare `directoryRead` never receives that call. She can leave the setting out and skip the implementation. If she later adds a `templates/` folder that agents should browse, she implements the method and declares `directoryRead`.